**`client.beta.organization.serviceAccounts` (Anthropic TypeScript SDK)**

`client.beta.organization.serviceAccounts` is the beta resource for an organization's service accounts, based at `/v1/organizations/service_accounts`. The `create`, `retrieve`, `update` and `archive` methods each return a `BetaServiceAccount`, and `list` returns a `BetaServiceAccountsPageCursor`. Methods that act on one account take `serviceAccountID` ahead of the parameters object; `create` and `list` take the parameters object alone.

```ts
client.beta.organization.serviceAccounts.create({ ...params });                     // POST base path
client.beta.organization.serviceAccounts.list({ ...params });                       // GET base path
client.beta.organization.serviceAccounts.retrieve(serviceAccountID, { ...params }); // GET .../{service_account_id}
client.beta.organization.serviceAccounts.update(serviceAccountID, { ...params });   // POST .../{service_account_id}
client.beta.organization.serviceAccounts.archive(serviceAccountID, { ...params });  // POST .../{service_account_id}/archive
```